Sorting by label looked like a shortcut. A developer at a water-testing lab marked every beta Claude feature as "stops working once we bring our own key" and moved on.

That rule gives wrong answers for Claude Enterprise with customer-managed encryption keys (CMEK). Four beta features split two ways:

- Claude Science and design systems are encrypted with the lab's key.
- Claude Security and Claude Code contribution metrics from GitHub are off, whatever the organization's settings say.

Each feature therefore has to be looked up by name. Anthropic's general warning still stands: beta and research preview features might not be covered by CMEK and can break in CMEK organizations. Its list of features that turn off or change is also not exhaustive, so the lab's team should review that list together before setting up CMEK.